The slug is the short identifier that the `/matter-intake` skill in the litigation-legal plugin (anthropics/claude-for-legal) generates from a matter's name. It is written in lowercase, with hyphens, and ends with the year. The skill's illustrative examples are `acme-v-us-2026`, `employment-smith-2026` and `ftc-inquiry-2026`. Before anything is written, the skill tells Claude to confirm that the slug is unique in `_log.yaml`, the portfolio's structured log of matters.